**`anthropic-efs-<RoleDigest>-` compared with `anthropic-efs-ingest`**

`anthropic-efs-<RoleDigest>-` and `anthropic-efs-ingest` stand for two role naming styles on a customer-owned bucket in Enterprise Frontier Safeguards (EFS, beta) on Claude Platform. When role names start with the first, the bucket can receive Transcripts and Safety Cases. The second is a fixed name, and a bucket with fixed role names can't receive them. In that case, change to a new bucket and choose it under **Sealed Safety Data storage** as well as **Safety Case and Transcript storage**.